Anthropic's Bug Bounty Program Guidelines are defined on the company's HackerOne program page, hackerone.com/anthropic. The security policy of the anthropics/claude-code-action repository, which holds Claude Code Action, gives this location under the heading "Anthropic Bug Bounty". HackerOne is also where Anthropic's security program is managed, according to the same SECURITY.md file.